Prompt caching on Claude Sonnet 5.6 has three prices, each per million tokens (MTok). A 5-minute cache write is $2.50 / MTok, a 1-hour cache write is $4 / MTok, and a cache read is $0.10 / MTok. The read price equals 5% of Claude Sonnet 5.6's $2 / MTok base input price. Cache read percentages vary by model, so this figure should not be assumed for every Claude model.